**Q: I'm new to this. Can Claude set up an uptime check for me in Better Stack, and what else along those lines can it create?**

The Better Stack plugin for Claude has a tool named `create_monitor`, and managing uptime monitors is one of the tasks that its marketplace listing says the agent can handle in natural language. The tool list also includes `create_heartbeat`, `create_metric_expression`, `create_error_issue` and `create_release`. As the names indicate, these create a heartbeat, a metric expression, an error issue and a release, respectively. The listing gives the tool names without describing their parameters. The plugin works by connecting Claude to your Better Stack Uptime and Telemetry data.